A contractor named Tomasz wires a form dialog into an internal help-desk client. When a server asks the user a question mid-call, he has been returning answers under labels he made up, such as `answer1`, and the labels no longer match anything the server asked.

The Model Context Protocol's SEP-2322 (Multi Round-Trip Requests, Final, created 2026-02-03) pairs questions and answers by key. A server lists its questions in `inputRequests`; the client's retry puts each reply in `inputResponses` under the identical key. For an elicitation, a request that asks the user for information, an accepted answer has `"action": "accept"` and a `content` object that fits the server's `requestedSchema`. If the server's key is `resolution` and its schema requires a string property called `resolution`, Tomasz sends:

```json
"inputResponses": {
  "resolution": {
    "action": "accept",
    "content": { "resolution": "Duplicate" }
  }
}
```

Because the SEP is a historical record of the accepted design, he checks the current MCP specification for authoritative requirements.